# Worked example: turning a Foundry request into a stream in Python

A developer wants a terminal script that asks `claude-sonnet-5-6` on Foundry for a haiku and shows the text as it comes in. The script uses the Anthropic Python SDK and its synchronous Foundry client, `AnthropicFoundry`.

**Stage 1: setup.** Running `pip install anthropic` provides the Foundry client, and `from anthropic import AnthropicFoundry` brings it into the script.

**Stage 2: a basic request.** Before streaming anything, the developer tries the connection with an API key and one call to `client.messages.create`.

```python
from anthropic import AnthropicFoundry

client = AnthropicFoundry(api_key="...", resource="my-resource")

message = client.messages.create(
    model="claude-sonnet-5-6",
    max_tokens=1024,
    messages=[{"role": "user", "content": "Hello!"}],
)
```

**Stage 3: moving the key.** The developer stores the key in an environment variable named `ANTHROPIC_FOUNDRY_API_KEY`. That variable is the default for the `api_key` argument of `AnthropicFoundry`, so the argument can be removed from the constructor.

**Stage 4: streaming.** Streaming means reading the reply in pieces of text. The call changes from `client.messages.create` to `client.messages.stream`, used in a `with` statement that binds the name `stream`. A `for` loop over `stream.text_stream` then receives the text.

```python
from anthropic import AnthropicFoundry

client = AnthropicFoundry(resource="my-resource")

with client.messages.stream(
    model="claude-sonnet-5-6",
    max_tokens=1024,
    messages=[{"role": "user", "content": "Write a haiku about programming"}],
) as stream:
    for text in stream.text_stream:
        print(text, end="", flush=True)
```

The `model` and `max_tokens` values carried over from stage 2 unchanged, and only the prompt inside `messages` is new. In the loop, `end=""` keeps the pieces joined together and `flush=True` sends each one to the terminal right away.